**Forum thread: "My extractor returns 400 on Claude Sonnet 5.6"**

**Original post.** I changed my data extractor from `claude-sonnet-4-5` to `claude-sonnet-5-6` on the Messages API. It sends `thinking={"type": "disabled"}` from Python, sets `temperature` and `top_k`, and uses the tool choice `tool` so that my extraction tool always gets called. The error begins with `"thinking.type.disabled" is not supported for this model`. I saw `"between_tools"` mentioned somewhere. Is that the new name for off?

**Reply.** Not on this model. Claude Sonnet 5.6 returns a 400 `invalid_request_error` for `"between_tools"` too, naming that type instead. The rest of your message holds the fix: `Use "thinking.type.adaptive" and to minimize thinking, set "output_config.effort" to "low".` Adaptive means that the model determines when and how much to think.

The value `"between_tools"` belongs to Claude Sonnet 5.5, where it turns thinking off. You would send `thinking={"type": "between_tools"}` only if you fell back to Claude Sonnet 5.5 because 5.6 stayed too slow with `low` effort and a prompt to think less. That advice applies to anyone arriving from Claude Sonnet 5, 4.6, 4.5 or 4, or Claude Haiku 5.5 or 4.5.

**Second reply.** Two more things in your request can each return a 400 on Claude Sonnet 5.6:

- **Sampling parameters.** Remove `temperature` and `top_k`, and don't add `top_p`. All three have to be omitted.
- **Tool choice.** The values `tool` and `any` force tool use, which this model doesn't offer. Pick `auto` or `none`, and use an alternative to forced tool use for your extraction step.